**Q: How do I get the text out of a multi-page PDF in Python so Claude can summarize it?**

The Claude Cookbook guide "Summarization with Claude" (August 7, 2024) does it with the `pypdf` package. Open the file in binary mode, build a `PdfReader`, and loop over its pages, appending each page's text and a newline to a single string:

```python
import pypdf

def extract_text_from_pdf(pdf_path):
    with open(pdf_path, "rb") as file:
        reader = pypdf.PdfReader(file)
        text = ""
        for page in reader.pages:
            text += page.extract_text() + "\n"
    return text
```

Note the `"rb"` flag, which is what selects binary reading. The function returns one string containing every page in order. Extraction is only the first stage of data preparation: the guide then cleans the text and readies it for input to the model.